To read a finding once a Claude Security scan has ended, select it with the arrow keys or `k` and `j`, which also scroll, and press `Enter`. The narration log opens with `l`, the map alone with `m`, and the key list and map legend with `?`. `Ctrl+L` redraws the screen and `Tab` advances to the next panel. Two keys work only on Linux: `Shift+Tab` returns to the previous panel, and `Ctrl+Z` drops to the shell, where the scan can stay paused until the user types `fg`. These bindings belong to the full-screen `claude-security --tui` view.